**Verifying an event without knowing its leaf version**

A developer checking Access Transparency events against the beta transparency log will find no schema version in Claude Compliance API Activity Feed responses or in proof responses. Verification does not depend on one. The rebuild rule says to reconstruct the event's leaf, its log entry, under each version covering the event's string-valued optional fields, and to accept a match between any resulting hash and the inclusion proof. To see which version was actually written, read the leaf's first byte, which is visible only in an entry bundle, the log's download of raw leaf entries.